**Comparison: index-based retrieval, agentic search and symbol-level navigation**

Anthropic's May 14, 2026 article on large codebases contrasts the way Claude Code finds code with the way RAG-powered AI coding tools do it.

| | RAG-powered tools | Claude Code's agentic search |
|---|---|---|
| Method | Embed the entire codebase, then retrieve relevant chunks at query time | Traverses the file system, reads files, uses grep and follows references |
| What is searched | An index built earlier | The live codebase, locally on the developer's machine |
| Upkeep | An embedding pipeline | No index to build, maintain or upload to a server |
| Weakness | Results can be stale | Needs starting context to know where to look |

The trouble with an index, Anthropic says, is that embedding pipelines can't keep up with active engineering teams, so these systems can fail at large scale. A query may return a function renamed two weeks ago, or point to a module deleted in the last sprint, and nothing signals that the result is out of date.

Agentic search avoids those failures because there is no embedding pipeline or centralized index. Its tradeoff is that it works best when CLAUDE.md context files and skills have told Claude where to begin. A request for every instance of a vague pattern in a billion-line codebase hits context-window limits before the work starts.

Text search can be supplemented with language server protocol (LSP) integrations, the technology behind an IDE's "go to definition" and "find all references." With LSP, Claude can follow a call to its definition, trace references across files, and tell apart identically named functions in different languages. Lacking it, Claude pattern-matches on text and can land on the wrong symbol. Anthropic ranks LSP among the highest-value investments for multi-language codebases.